A clinical development team that wants a protocol draft, a warning about endpoints that carry risk, and findings it can follow back to where they came from can get all three from Claude. The team attaches its files on the drug and asks Claude to use the sample Clinical Trial Protocol skill. Expert review remains necessary afterward, because nothing in the resulting document counts as medical, legal or regulatory advice.